**A better number alone does not earn a kept change**

An improved result is not sufficient evidence when the predicted cause is missing from the usage data. That rule governs the Claude API skill's `hillclimb` search, which tests one proposed change per round on the whole evaluation set and requires both a moved number and a visible mechanism, such as fewer output tokens after effort is lowered. Three empty rounds in a row are the stopping signal, and fresh runs then check whether the winner holds.